# Code review: forcing a delivery mode in an MCP Events client

This change uses the illustrative Python client SDK from the non-normative guidance in MCP SEP-3415 (Events extension, created 2026-10-05, status Final and kept as a historical record of the accepted design).

```python
client = MCPClient(server_url="...")

sub = await client.subscribe("incident.created", arguments={...}, delivery="webhook")
async for event in sub:
    ...
```

**Blocking: the override will fail.** The `delivery` argument replaces the SDK's automatic choice for this one subscription. `delivery="webhook"` is an error when `WebhookConfig` is not set or when the server does not support webhook, and this client has no `WebhookConfig`. Changing it to `delivery="push"` carries its own risk: it errors if the server does not support push.

**Weigh the costs before picking a replacement.** Webhook gives low latency without tying up a persistent connection. Push is equally low latency but holds a connection open, and the SDK selects it automatically only when the server lists it and the transport streams (stdio, or HTTP when webhook is not configured). Poll needs no server state and no persistent connection:

```python
sub = await client.subscribe("incident.created", arguments={...}, delivery="poll")
```

**No timer code is needed for poll.** The SDK runs a background loop for each subscription. It calls `events/poll` at the interval that the server recommends, clamped to a configurable floor whose default is 1000 ms, and hands events to the async iterator that `async for` reads. The caller neither writes nor manages that loop.

**The empty loop body needs a decision.** The extension leaves it to the application how an event reaches the model. The SDK surfaces the event to the agent runtime, which might add it to the conversation context, start a new agent turn or queue it for processing.